**Q: We use the Anthropic SDKs in Python, Go and Java. I assumed the MCP conversion helpers throw the same exception everywhere when a value can't be converted. Right?**

Not quite: the name depends on the language, and Go doesn't throw. The client-side helpers convert Model Context Protocol (MCP) tools, prompts and resources into Claude API types, and they fail when the Claude API doesn't support the MCP value. The error you get is:

| SDK | Error | Delivery |
| --- | --- | --- |
| Python | `UnsupportedMCPValueError` | Thrown |
| Go | `UnsupportedValueError` | Returned as an error |
| Java, C# | `AnthropicInvalidDataException` | Thrown |

`UnsupportedMCPValueError` is the general name, with Go, Java and C# as the exceptions. For your stack, catch it in Python, check the returned error in Go, and catch `AnthropicInvalidDataException` in Java.